**Showing users how to move to a new command version**

When a release of a Claude Code slash command reorders its arguments or drops a flag, users need to spot the change and rewrite their calls. One pattern marks each such changelog entry with `BREAKING:`, then pairs the old call with the new one and states which flag replaces the removed one:

```markdown
    Old: /command arg1 arg2 --old-flag
    New: /command arg2 arg1

  The --old-flag is removed. Use --new-flag instead.
```

Those example lines sit under MIGRATION NOTES in the sample changelog comment provided by the command-development skill of the plugin-dev plugin in anthropics/claude-plugins-official.